**Q: So a compaction summary is basically just a to-do list of what's finished? What happens to things the agent figured out along the way?**

It can hold more than progress. In the Claude Cookbook demo of November 24, 2025, which used SDK-based compaction (`compaction_control` in the Anthropic Python SDK, 0.74.1 or later, replacing history with a summary), Claude's summaries also carried forward what it had learned:

- **Knowledge base facts:** password reset links expire in 1 hour, and refunds take 5-7 business days.
- **Gaps:** the knowledge base had no shipping information and no product category.
- **Routing patterns:** account-services handled account access issues, and billing-team handled billing and payment inquiries.
- **Remaining work:** one ticket left, at step 3 of 7.

Opus 4.6 users are advised to use server-side compaction.